`%5B%5D` is the percent-encoded form of `[]`, and it works in place of the literal brackets in `event_deltas[]`, the query parameter that opts a Claude Managed Agents (beta) stream in to live previews:

```text
/v1/sessions/{session_id}/events/stream?event_deltas%5B%5D=agent.message
```

The literal brackets need care because shells treat `[]` as a glob pattern. Whenever a request is built in a shell, the URL should be quoted.